"Impact trends: What agents may change in 2026" is the part of Anthropic's 2026 Agentic Coding Trends Report that contains Trends 6, 7 and 8. Trend 6 is titled "Productivity gains reshape software development economics." Trend 7 is "Non-technical use cases expand across organizations." Trend 8 is "Agentic coding improves security defenses—but also offensive uses." Each of the three trends comes with a set of predictions from Anthropic about 2026.